**Letting Claude choose between a full read and a jump**

Before Claude can decide whether to read a long document from start to finish or skip to one section, it has to know what the document covers, and a preview of the opening lines would not otherwise show that. For Agent Skills, which bundle reference files alongside their `SKILL.md` instructions, the fix goes at the very top of each reference file that exceeds 100 lines. That fix is a table of contents.